For a museum kiosk, a volunteer coder wrote a Python function that reports gallery hours. He wants Claude to use it and wants to watch each message as the exchange unfolds.

The Anthropic Python SDK's tool runner (beta) executes tools when Claude calls them. It is created with `client.beta.messages.tool_runner`, and functions decorated with `@beta_tool` go straight into `tools`:

```python
from anthropic import Anthropic, beta_tool

client = Anthropic()

@beta_tool
def gallery_hours(gallery: str) -> str:
    """Get opening hours for a gallery.

    Args:
        gallery: Gallery name
    """
    return "10:00 to 17:00"

runner = client.beta.messages.tool_runner(
    model="claude-opus-5-6",
    max_tokens=1024,
    tools=[gallery_hours],
    messages=[{"role": "user", "content": "When does the fossil hall close?"}],
)
for message in runner:
    print(message)
```

Looping with `for message in runner:` yields each message. The runner handles the request/response cycle and conversation state, so he writes no code to pass results back.